**What a rating in a commercial Claude product can be used for**

Training AI models, studying how users behave, carrying out research and measuring how effective its services are: Anthropic may do each of these, as permitted under applicable laws, with one particular kind of data from its commercial products. Ordinary inputs and outputs from products like Claude for Work and the Anthropic API are excluded from training by default. The data in question is feedback that users choose to send, for example through the thumbs up/down button.